Everything at a ferry operator's timetable service is written in Go, including the component that starts isolated jobs. The team is adding a schedule-checking agent and would like that component to pick up agent sessions directly, without a command-line tool calling a shell script.

The SDK poller in Claude Managed Agents (beta) fits. It replaces `ant beta:worker poll --on-work` when your own code should claim self-hosted work. Three SDKs provide it: Go as `environments.NewWorkPoller()`, TypeScript as `new WorkPoller()`, and Python as `client.beta.environments.work.poller()`.

Its job is narrow. It polls the environment's queue and hands over each claimed session, and it does not start anything. The ferry team's Go code launches the sandbox for that session. Because this code sits between the claim and the worker, it also forwards the work item's `Secret` field into that one sandbox.